**If we hook Claude Enterprise up to something like Google Drive, I assume it honors the permissions each person already has there. Is that correct, and can admins restrict things further?**

Correct on the first point: connectors in Claude Enterprise respect the permissions that users already have in the underlying systems. Connectors are the links that give Claude context from tools such as Gmail, Google Drive, and Slack. Admins have controls of their own under what Anthropic calls connector governance. They approve which connectors are available org-wide, and they set per-tool permissions.